To have a model check whether a single eval case is sound, give it three things: the case's prompt, its reference answer, and an account of how the grader reaches pass or fail. These fill the placeholders `{prompt}`, `{gold}` and `{grader_description}`. Ask for a yes/no answer on each possible issue, with a one-line reason attached to any yes, and include the instruction "Be conservative - only flag when reasonably confident." A template built this way is a per-case LLM auditor prompt, used when auditing evals for applications on Claude Platform.